**How to Build Test Sets for a Claude Ticket Router**

Four of the standard criteria for routing support tickets with Claude can be checked by preparing tickets and running them through the classifier. Each test has its own target.

1. **Assemble standardized inputs.** Keep this set fixed and run it against the model periodically. The result is classification consistency, meaning how steadily Claude labels similar tickets as time passes. Look for at least 95 percent, because routing reliability rests on this number.

2. **Collect the odd tickets.** Gather unusual or complex requests into a separate edge case set and measure routing accuracy on it. These inputs are hard, so the bar is lower: 80 percent accuracy or better.

3. **Group tickets by language.** Calculate routing accuracy for each language that customers write in, then compare the results with your primary language. A non-primary language should trail by no more than 5–10 percent.

4. **Introduce new ticket types.** This step tests adaptation speed, or how fast Claude adjusts to new categories or shifting ticket patterns. Add the new types and track how long the model takes to reach satisfactory accuracy on them, for example above 90 percent. The goal is to get there within 50–100 sample tickets.

In steps 2 through 4, routing accuracy means the percentage of tickets assigned to the correct team or person on the first attempt. Reporting the four results separately shows which kind of input falls short of its own threshold.